Writers on a fan fiction site choose which Claude model drafts their scenes, and a separate toggle asks for the model to run in the United States. The developer wants to gray out that toggle for any model that can't honor it.

The toggle maps to data residency on Claude Platform, specifically the `inference_geo` parameter of the Messages API. These models are listed as supporting data residency:

- Fable: `claude-fable-5-2`, `claude-fable-5-1`, `claude-fable-5`
- Mythos: `claude-mythos-5-2`, `claude-mythos-5-1`, `claude-mythos-5`, `claude-mythos-preview`
- Opus: `claude-opus-5-6`, `claude-opus-5-5`, `claude-opus-5`, `claude-opus-4-8`, `claude-opus-4-7`, `claude-opus-4-6`
- Sonnet: `claude-sonnet-5-6`, `claude-sonnet-5-5`, `claude-sonnet-5`, `claude-sonnet-4-6`
- Haiku: `claude-haiku-5-5`

Keeping these IDs in an allowlist lets the app enable the toggle only where it works. For models earlier than Claude 4.6 it should stay off, since sending `inference_geo` to them returns a 400 error.